What goes wrong most often when K–5 lessons are adapted for below-level readers? One answer is that comprehension supports get applied to a child whose underlying difficulty lies in foundational skills. Those supports do not make up for weak decoding or fluency, because comprehension work depends on both as hard prerequisites. This is the position taken under rule R3.5 of `references/ela.md`, the English language arts pedagogy file of the `k12-lesson-differentiation` skill in Anthropic's k12-teacher-skills repository.